**Claude's streamed words come out chopped in my text-to-speech app. Why?** *I hand every incoming piece to the speech engine as its own phrase. I figured one piece equals one word.*

A piece is a text fragment, and it can begin or end in the middle of a word. This is a valid Messages API event for a `text` block:

```sse
event: content_block_delta
data: {"type": "content_block_delta","index": 0,"delta": {"type": "text_delta", "text": "ello frien"}}
```

Here `"ello frien"` is cut at both ends. The `delta` is an update to a block in the message's `content`, and `index` says which block it updates (block 0 in this event). Append each `text_delta` fragment to the text collected for that `index`, then find word or sentence boundaries in the joined text before you send anything to speech.